To figure out why a Claude Tag rule lookup failed, Nadia's code searches the whole raw response text for words like "scope". The approach is fragile, and she would like one dependable place to look.

For the Claude API's beta Get Bundle Domain endpoint, which fetches a single Bundle Domain (a Bundle's network rule) with `GET /v1/organizations/claude_tag/bundles/{bundle_id}/domains/{domain_id}`, that place is `error.details.error_code` in the response body. Nadia parses the JSON, follows `error`, then `details`, then `error_code`, and compares the value with the endpoint's listed codes, such as `api_key_scope_missing` or `organization_level_scoped_api_key_required`, both of which arrive with HTTP status 403.

Those endpoint-specific codes are not the only possible failures. Like any method in the Claude API, this one can also return the general HTTP errors, so her code needs a path for those as well.